**Seeing `url_not_allowed` on literally every search from one of my agents, even for harmless queries. Is the tool broken?**

Read the error text. If it includes `no domain is permitted`, the tool is working as configured: in your Claude Managed Agents (beta) multiagent session, the `allowed_domains` lists that combine for that agent have no domain in common. For example, the session's agent allows only `example.com` while an agent in the `predefined_agents` list of `subagents` allows only `example.net`.

In that state `web_search` or `web_fetch` remains available to the agent, but each call fails with that error, and the tool description informs the model of the same condition. Prevent it by keeping each listed agent's `allowed_domains` inside the `allowed_domains` of the session's agent, such as `docs.example.com` under `example.com`.